**Q: I assumed arguments follow the URL order, so I wrote `client.beta.sessions.threads.retrieve(session_id, thread_id)`. It doesn't work. What's the rule?**

The order is not the URL order. For nested beta resources in the Anthropic Python SDK (environment work items, session resources and session threads), a method that acts on one item takes that item's own ID first, and the parent ID is keyword-only. A method that acts on the whole collection has no item ID, so the parent ID becomes the first positional argument.

```python
# One item: own ID first, parent ID by keyword
thread = client.beta.sessions.threads.retrieve(thread_id, session_id=session_id)

# Collection: parent ID is positional
resources = client.beta.sessions.resources.list(session_id)
work = client.beta.environments.work.poll(environment_id)
```

In a signature like `retrieve(thread_id, *, session_id)`, the `*` is what makes `session_id` keyword-only.